Which product an application is built on determines how it gives Claude a fresh operator instruction partway through. An application calling the Messages API manages the `messages` array itself, so it places a `{"role": "system"}` entry where the new rule becomes relevant. An application running on Managed Agents uses an event for the job, and the event is called `system.message`. Both mechanisms belong to one feature, mid-conversation system messages, which only select Claude models support.